**Q: Where does session history end up when we self-host Managed Agents, and does our ZDR arrangement with Anthropic still count?**

Session history is stored in your own database when you run self-hosted Claude Managed Agents, the option Anthropic announced in private beta on November 12, 2026. As for zero data retention (ZDR), it carries over on one condition: your organization must have ZDR in place with Anthropic. If it does, ZDR applies to the requests sent to Claude in the same way as it applies to any other Messages API call. So the history of an agent's session stays in a database that you operate, while your existing ZDR arrangement covers the requests to Claude.